Priya runs weekly sales reporting for a regional furniture retailer. Her company's data is in Looker, and she wants to know whether she can reach it from Claude. She has heard that add-ons exist for Claude but is unsure whether one covers her analytics tool.

The Claude plugin marketplace on claude.com lists a plugin called Looker. Its listing reads: "Connect to Looker and interact with your data using LookML." That description names both parts of what Priya wants: a connection to Looker, and a way to work with her data through LookML. The listing carries the "Anthropic verified" label.

Priya can find the plugin at https://claude.com/marketplace/plugins/looker, check that label on the page, and install it from there.